You may want Claude Code to load a rotated client certificate and key only at startup or when it applies settings, and not in response to a connection reset or TLS handshake error. Disabling the connection-error re-read of the mTLS files produces exactly that behavior. The environment variable that does it is `CLAUDE_CODE_DISABLE_MTLS_RELOAD_ON_STALE_CONNECTION`, with the value `1`:

```bash
export CLAUDE_CODE_DISABLE_MTLS_RELOAD_ON_STALE_CONNECTION=1
```